A translator wants Claude to work on her home computer while she runs errands, but nothing happened when she last tried, and she had closed her laptop before leaving.

Computer use in Claude Cowork and Claude Code, which lets Claude point, click and navigate on screen, has a few requirements. It is supported on macOS and Windows. The user has to enable it in the desktop app settings, and the desktop app must be awake and running, so she should check that her computer stays awake with the app open. Anthropic's setup instructions at the announcement then had users pair the desktop app with the mobile app and try handing off a task from their phone. Dispatch, the phone hand-off feature in Claude Cowork, was retired according to Anthropic's update of December 11, 2026.